Every day at eight, Tobias, a junior account executive, opens one ad dashboard after another to see whether anything went wrong overnight. Last week he missed a campaign that had quietly stopped showing, and the client noticed before he did.

The Whatagraph Marketing plugin for Claude has an item for this routine, `daily-check`, described as a morning check of every client's ad accounts. It sets yesterday against the recent average, so an unusual day stands out. It looks for spend moving without results, for campaigns that stopped delivering, and for cost per result outside range. The campaign Tobias missed belongs to the second of those categories. Because the check spans every client's accounts, it covers the same ground as his tour of separate dashboards.